**Inconsistent results across runs of the same skill eval**

One test case for an Agent Skill passes, then fails, then passes again when rerun. Model randomness may be making that eval flaky. Alternatively, the skill's wording may leave room for a different reading on every run, in which case tightening the instructions with examples or more precise guidance is the remedy. In the aggregated benchmark, this inconsistency appears as a high `stddev` (standard deviation), a figure that carries meaning only when every eval has several runs behind it.